So that Canopy's entities have one definition each, the coding agent building the app is told always to import types from `@canopy/shared` and never to redefine them. The authoritative versions are the Zod schemas under `shared/src/schemas/`, and the prose field lists that accompany them serve only as context for human readers. This rule opens the core data entities part of the Canopy build plan, `prompts/canopy/BUILD_PLAN.md` in the archived anthropics/riv2025-long-horizon-coding-agent-demo repository.